Nadia runs the technical side of a language-tutoring service. A lesson response from the Claude API paused, and her server tried to carry it on without including the continuation value that came with the pause. The API refused the request.

She hit `resumption_token_required`, a Claude API beta Messages error returned with HTTP status 400. When `resumption` is enabled, a token is the only thing that can continue this response, so a continuation attempt without one fails.

What Nadia does next depends on the paused response. If it contains a token, she sends that token, the value the API calls `resumption.token`. If the paused response has no token, she has two other choices: start a new turn, or disable `resumption`.